**Worked Example: A Team Lead's Week with Geekbot and Claude**

Geekbot is a standup and polling assistant for Slack and Microsoft Teams. Its Claude marketplace listing says it helps engineering managers, people/HR managers, team leads and remote teams, with requests such as "Collect team blockers", "Monitor employee engagement", "Run a pulse survey" and "Submit my daily update". This example follows a hypothetical team lead and matches each task to the tools whose names fit it. Tools are the named operations that the integration gives Claude.

**Before starting.** The team lead confirms that the team has a Geekbot paid plan, because connecting Geekbot to Claude requires one.

**Monday.** She wants a standup for a new project. The standup tools are `create_standup`, `list_standups` and `get_standup_participation`. The integration also offers `list_team_members` and `get_current_user`.

**Tuesday.** She types "Submit my daily update". Submitting standup reports and answering daily check-ins are both things that the connection allows. The report tools are `post_report`, `list_reports`, `edit_report` and `delete_report`, so a mistaken report has a matching edit or delete tool.

**Wednesday.** She plans a day away. Out-of-office entries have four tools: `create_out_of_office`, `list_out_of_office`, `edit_out_of_office` and `delete_out_of_office`.

**Thursday.** She asks Claude to "Collect team blockers". Reviewing team updates and reading status reports are listed uses of the connection, alongside creating polls and surveys.

**Friday.** She asks Claude to summarize the weekly recap, another use that Geekbot's listing names for a connected account.